**Q: What should my script parse in the response from `/v1/agents/<agent_id>/pause` on a self-hosted Claude Managed Agents server?**

The body is the agent itself, carrying a `status` object. A shortened response looks like this:

```json
{
  "id": "agent_local_011CYm1BLqPXpQRk5khsSXrs",
  "type": "agent",
  "status": {
    "type": "pausing",
    "paused_reason": {
      "type": "manual",
      "paused_by": { "type": "api_actor", "api_key_id": "server" },
      "paused_at": "2026-11-30T19:47:31.371070Z"
    }
  }
}
```

Watch `status.type`. It reads `pausing` in this response and changes to `paused` later, usually within 30 seconds, so have the script retrieve the agent again until it does. Inside `paused_reason` you get the reason type, the actor in `paused_by`, and the timestamp in `paused_at`. Even `paused` covers only what the server has recorded about the agent's own sessions, so also check which containers or pods still run.